**Q: My understanding is that the code-modernization plugin's AngularJS-to-React trial never had an independent verification. Do I have that right?**

You do. When Anthropic's Claude Code plugin was tried on AngularJS RealWorld (AngularJS 1.5), moving it to React and TypeScript, the result was checked only by the build step itself, with no separate verification run.

The trial found 79 business rules, 5 of them critical, and rewrote the articles service. That rewrite had 166 tests and 29 comparison cases against recorded responses of the real API. Of those cases, 23 were identical, 6 were differences approved as deliberate, and none were unexplained. The tester played the person giving such approvals during these trials.